**Q: I've heard Claude Code mods can approve tool calls. I assume that means any mod a developer installs can wave through a command our `deny` rules block?**

By default it can't. Mods, which are plugins that run code inside Claude Code, can approve tool calls, but deny rules take precedence over users' mods while `allowModsToOverrideDenyRules` is unset. That option belongs to the built-in guard, the policy mod that Claude Code loads ahead of user-installed mods.

Setting it to `true` reverses this: a user's mod that approves tool calls can then approve a call past most of the outcomes that stay in place by default, including a `deny` rule. Claude Code reads the option from managed settings under `pluginConfigs`, keyed by `cc-plugin-sec-default@builtin`. Leave it unset if you want deny rules to win.